**Troubleshooting: a ticket about a plan went to "billing" instead of "account"**

*Applies to:* the Python routing example in the Claude Cookbook recipe "Basic workflows", published December 19, 2024, in which a model call assigns each support ticket to one of four specialized prompts ("billing", "technical", "account", "product").

*Symptom.* A ticket mentions the customer's plan, which sounds like an account matter, yet the reply begins with "Billing Support Response:".

*What the opening words tell you.* Guideline 1 of every route prompt dictates how the reply starts. The four openings are "Billing Support Response:", "Technical Support Response:", "Account Support Response:" and "Product Support Response:". A billing opening points to the billing prompt.

*Why such a ticket can land there.* The recipe's published sample output contains this case. Sarah saw a $49.99 charge on her credit card and believed she was on the $29.99 plan. The model noted that the ticket touched on account plans but reasoned that the core issue was charges and payment processing, and it selected "billing".

*What to expect from that route.* The prompt reads:

```python
"billing": """You are a billing support specialist. Follow these guidelines:
    1. Always start with "Billing Support Response:"
    2. First acknowledge the specific billing issue
    3. Explain any charges or discrepancies clearly
    4. List concrete next steps with timeline
    5. End with payment options if relevant

    Keep responses professional but friendly.

    Input: """,
```

In the sample run, the reply to Sarah acknowledged the gap between $49.99 and $29.99, offered possible causes for it, laid out dated next steps such as a review within 1 business day, and included payment options near the end.